# Decision Guide: Sorting AI Disruptions in Your Field

This guide is for educators working through "AI's impact and your discipline", a lesson in the Claude Academy course on teaching AI Fluency. It arranges the lesson's ideas around decisions you face when AI changes something in your teaching.

**Which part of your teaching is actually changing?**
Check curriculum, pedagogy, and assessment separately, because the lesson holds that disruption isn't uniform. Your assessments might transform while the curriculum holds steady. Your pedagogy might evolve while the core content stays constant.

**Which key question does the change raise?**

| If the change concerns | Ask the lesson's question |
|---|---|
| Work that AI takes over | What gets automated in your field? |
| Work that people and AI do together | Where does human-AI partnership add the most value? |
| Students' responsibilities after graduation | How do we prepare students to manage and remain accountable for AI systems in their future careers? |

**Is it an opportunity or a problem?**
The lesson offers frameworks for analyzing AI's impacts and recognizes both outcomes. Certain disruptions are opportunities, which you leverage. Others are problems, which you solve. Your own expertise is what determines the category, so rely on it when making the call.

**Are you ready to adapt the framework with others?**
If your next aim is to make the AI Fluency Framework specific to your field, continue to the following lesson in the course. There you apply your disciplinary knowledge and work with colleagues to develop discipline-specific applications of the 4Ds.